**My code reads `id` from the response after deleting a user profile with the Claude API. A teammate says that's wrong, but the value looks correct to me. Who's right?**

You both have a point. In the `DeletedUserProfile` object returned by `DELETE /v1/user_profiles/{user_profile_id}`, the `id` field does hold the right value, but it is deprecated. The field to use is `user_profile_id`, the identifier of the deleted user profile, prefixed `uprof_`. The two always contain the same value, which is why your code appears fine. Switching means reading `user_profile_id` wherever you now read `id`, and the ID you get back will be identical.